**Inside `FlexibleOrchestrator.process()`: plan, parse, delegate, return**

The orchestrator-workers recipe in the Claude Cookbook, published December 19, 2024, is a Python example in which one LLM call (the orchestrator) plans subtasks and further calls (the workers) carry them out. The method `FlexibleOrchestrator.process(task, context)` coordinates both phases. It relies on two helpers: `llm_call` sends a prompt to Claude and returns the text, and `extract_xml(text, tag)` returns the content found inside an XML tag. The class's own `_format_prompt` fills a template with variables.

Planning takes exactly one call. The orchestrator template receives the task and any context values, and the filled prompt goes to the model stored in `self.model`, which defaults to `claude-sonnet-5-5`:

```python
orchestrator_input = self._format_prompt(self.orchestrator_prompt, task=task, **context)
orchestrator_response = llm_call(orchestrator_input, model=self.model)

analysis = extract_xml(orchestrator_response, "analysis")
tasks_xml = extract_xml(orchestrator_response, "tasks")
tasks = parse_tasks(tasks_xml)
```

Two XML sections come out of that reply. The analysis is kept as text, while `parse_tasks()` converts the tasks section into a list of dictionaries with `type` and `description` keys.

Each dictionary, named `task_info`, then drives one worker. The worker sees the original task as well as its own assignment and the extra context:

```python
worker_input = self._format_prompt(
    self.worker_prompt,
    original_task=task,
    task_type=task_info["type"],
    task_description=task_info["description"],
    **context,
)
worker_response = llm_call(worker_input, model=self.model)
worker_content = extract_xml(worker_response, "response")
```

At the end, the method prints every worker's output and returns this dictionary:

```python
return {
    "analysis": analysis,
    "worker_results": worker_results,
}
```

Every entry in `worker_results` has the keys `type`, `description` and `result`. The outputs stay separate, because `process()` makes no closing LLM call to combine them.